A university's IT group has written new screening rules for staff use of Claude and fears false alarms on launch day. A developer proposes hard-coding every answer to allow and logging what the rules would have said.

Inference hooks, which send a Claude Enterprise organization's governed prompts to its AI security server for an allow or deny verdict, have controls for gradual rollout. Shadow mode observes verdicts on live traffic without acting on them, so the server can return real denials and nobody is blocked. That replaces the hard-coded workaround. A rollout percentage inspects a chosen fraction of requests, which lets the group start small.

Exclusions exempt particular people, under a specific condition: only members who are set to **Custom roles** and are assigned a chosen role. A member who isn't set to **Custom roles** isn't exempted.